A developer reaches Claude Code through a third-party provider chosen by her company. One of her messages gets flagged, and a question she has not met before appears, asking whether she wants to move to another model. She would prefer not to be asked at all.

The question arrived with Claude Code 2.1.359 on January 5, 2027. On third-party providers and with telemetry off, Claude Code began asking once whether to switch models when a message is flagged. Those are the setups the change covered, and her third-party provider places her among them.

Since it is asked once, she can simply answer it. To avoid it altogether, she sets `switchModelsOnFlag`, which skips the question. A teammate who runs Claude Code with telemetry off can use the same setting.